Account-level activities in the Compliance API Activity Feed are those that belong to a member's account rather than to a single organization. Because no one organization owns them, their `organization_id` is `null`. Recording is conditional: the feed captures these activities only for a member whose email address is on a domain that the parent organization has verified.